# Design note: constraints on a plugin archive sync service

This note covers a service that copies organization-owned plugins to internal storage through Anthropic's Plugins API. It calls Download Plugin Version Archive, `GET /v1/organizations/plugins/{plugin_id}/versions/{version}/content`, once for each Plugin Version and stores the `.zip` it receives.

## Eligibility

Deployment is limited to Claude Enterprise organizations, the only ones the Plugins API serves. A Claude Platform (Claude Console) organization cannot use the service, and neither can an organization that has HIPAA readiness enabled.

## Throughput

The ceiling is 300 requests per minute. It is tied to the organization in which the key was created; for a key without its own organization, the parent organization is the one counted. Downloads have no separate pool, because every Plugins API `GET` request and every validation request shares the limit. The scheduler therefore needs a configurable pace that leaves room for other tools making those calls for the same organization.

## Download history

The Compliance API activity feed will not show what this service fetched. Only downloads from members' personal plugin marketplaces can be recorded there, and downloads of organization-owned plugins never are. To know which versions it has already copied, the service keeps its own list of plugin and version IDs.

## Error handling

On failure the service logs the HTTP status together with `error.details.error_code` from the response body. Two of the endpoint's codes, `cmek_key_disabled` and `cmek_key_network_blocked`, share status 400, so the status alone cannot tell them apart. The third, `sandbox_egress_restricted`, comes with status 403. A fallback branch handles the general HTTP errors that any method can return.